**`session.thread_*` webhook event types (Claude API beta)**

`session.thread_created`, `session.thread_idled` and `session.thread_terminated` are the session thread events in the Claude API beta webhooks. Their data carries two resource identifiers: `session_id` for the session, and `session_thread_id` for the session thread the event refers to. Both are strings.

```json
{
  "type": "session.thread_created",
  "organization_id": "<organization id>",
  "session_id": "<session id>",
  "session_thread_id": "<session thread id>",
  "workspace_id": "<workspace id>",
  "id": "<deprecated resource id>"
}
```